**The policy value `{"type": "always_ask"}`**

```json
{"type": "always_ask"}
```

Under this permission policy in Claude Managed Agents on Amazon Bedrock (beta), each tool call waits for approval. Covering a whole toolset takes two placements. One is the toolset's `default_config.permission_policy` (`defaultConfig.permissionPolicy` in Java and PHP, `DefaultConfig.PermissionPolicy` in C# and Go). The other is every entry in the toolset's `configs` list (`Configs` in C# and Go) that names a different policy. When the agent is new, both settings belong in the request that creates it.